**Analyzing data and producing files without your own handler**

A developer may want Claude to work through data or create files by running code, without writing anything that executes that code. The Claude API supports this with a sandboxed container on Anthropic's infrastructure, where both Bash and Python code can run. Because execution happens on Anthropic's side, the feature counts as a server tool. Its name is the code execution tool, `code_execution`.